**What the Linked status doesn't guarantee**

**Linked** on a customer in Claude Platform OAuth linked billing (beta) doesn't mean that every Claude API request can bill them. If you turned off operator-only authentication, a request from the operator service account alone gets `403 user_profile_not_billable`. Send it with the customer's own access token, and refresh the OAuth tokens first if that token has expired. If the customer shows as **Linked** and the request is correct, send a refused request's ID to Anthropic support, or to your Anthropic account team if you have one.